**What an EFS project does with requests that lack an active profile**

An Enterprise Frontier Safeguards (EFS) project is the Google Cloud project through which a platform sends Claude requests for its end customers with EFS. On the models that EFS covers, this project refuses any request that has no active user profile, the per-customer profile whose ID is sent in the `anthropic-user-profile-id` header. A platform on Claude Models on Google Cloud (Google managed) therefore uses other projects for its own traffic and for end customers without EFS. The feature is in beta.